Friday's build of a travel agency's itinerary plugin is held up by its content scan. The release engineer worries that agents have lost the tool and wonders whether next week's builds must wait.

Neither is the case for a new build in a Plugins API release pipeline on Claude Platform. The plugin is pinned, so members keep the served version in the meantime.

To look at Friday's build again, a later run skips the upload and starts at the pipeline step **Check the new version's scan**, using the ID kept from before. Any upload the engineer makes goes in as the next build, and later builds can still be uploaded. Once a later build has been promoted, the pipeline stops checking Friday's build.